# True or false: six claims about browser use executors

Each claim concerns the browser use tool (`browser_toolset_20260801`), where an executor in your application carries out the member tool calls that Claude returns. The answers hold for all supported models, including `claude-opus-5-5`.

**1. "An oversized screenshot is shrunk by the API."** False. Toolset images over the model's size limits are rejected, whether they come from `screenshot` or `zoom`. Resize them yourself, then multiply Claude's coordinates by the inverse of your factor before acting.

**2. "An image size accepted early in a session may be rejected later."** True. A stricter per-image limit applies when a request contains more than 20 images.

**3. "After a `zoom`, click positions are relative to the zoomed image."** False. The frame never changes. Both the zoom `region` and the coordinates that follow it are full-viewport pixels.

**4. "`scroll` and `scroll_to` take the same kind of target."** False. `scroll` accepts only coordinates, as do `left_click_drag`, `left_mouse_down`, `left_mouse_up` and `mouse_move`. `scroll_to` accepts only element references (tags such as `ref_2` from `read_page` or `find`), as do `form_input` and `file_upload`. The five click members, `left_click`, `right_click`, `middle_click`, `double_click` and `triple_click`, take either kind, and so does `hover`.

**5. "Each `read_page` call can restart numbering at `ref_1`."** False while the tab has not navigated. Claude may still hold earlier references, and renumbering invalidates them without any signal. A reference applies only to the tab that produced it, and it expires when that tab navigates or its DOM changes materially.

**6. "An executor that handles one call per round trip can still use the tool."** True. Put `disable_parallel_tool_use` set to `true` in `tool_choice`, and each turn contains at most one member call. The price is a larger number of round trips.